**DSA and original Diffie-Hellman in Claude Code on the web**

DSA and the original Diffie-Hellman were the subject of a deprecation for Claude Code on the web, announced with version 2.1.353 on December 18, 2026. It covered connections from cloud sessions to servers that support only DSA or the original Diffie-Hellman. Those connections were set to end on or after January 4, 2027, and the release told users to update such servers by then.